The `parse()` method belongs to `HttpResponseFor`, the object that the Anthropic Java SDK returns when an HTTP method call is prefixed with `withRawResponse()`. It deserializes the response into an instance of a Java class. For a Messages request to the Claude API, an `HttpResponseFor<Message>` yields a `Message`. In this snippet, `client` is an `AnthropicClient` and `params` is a `MessageCreateParams`:

```java
HttpResponseFor<Message> message = client.messages().withRawResponse().create(params);

Message parsedMessage = message.parse();
```